**New to this. What do I actually type in Claude.ai to get a chart comparing grant funders?**

Describe the decision and ask to see the tradeoffs. This example prompt for Claude.ai chat does both:

```text
I'm planning grant submissions for next year and there are a lot of funders to choose between. Can you show me the tradeoffs in a way I can actually see — like, which ones are long shots for big money versus safer bets for smaller awards? Flag anything with a deadline coming up soon.
```

The prompt states the situation, names the competing options (long shots for big money against safer bets for smaller awards), and asks for near deadlines to be flagged. If you have a spreadsheet of amounts, rough success rates and deadlines, attach it so the chart reflects your own pipeline.